Phase 1 of `/plugin-dev:create-plugin`, the plugin-dev command for creating Claude Code plugins, is called Discovery, and its output is a clear statement of the plugin's purpose and target users. If the command's arguments already make the purpose clear, Claude is to summarize it and identify the plugin type, such as integration, workflow, analysis or toolkit. If they do not, Claude asks what problem the plugin solves, who will use it and when, what it should do, and whether there are similar plugins to reference. Either way, it confirms its understanding with the user before proceeding.